**Can my Claude Code marketplace be named "Acme Tools!"?**

I assumed the marketplace name was just a label, so I made it friendly. `claude plugin validate` failed it.

**Answer:** The top-level `name` in `marketplace.json` is an identifier that users type. It goes after the `@` in a plugin id, as in `my-plugin@my-marketplace`, when someone installs a plugin. It may contain only letters, digits, `.`, `_`, and `-`, it has to begin with a letter or digit, and it can't contain `..`. Your space and exclamation mark break those rules, and `claude plugin validate` fails such names because Claude Code can't install plugins from a marketplace that uses one. `acme-tools` fits the character rules. Also stay clear of reserved names, such as `inline`, `builtin`, or anything starting with `claudeai-`.